A print shop manager receives a cash forecast with several warnings attached and asks what sorts of warning it can raise.

The cash-flow-snapshot skill in Anthropic's small-business plugin names four kinds of risk flag. A late-payer risk means a customer's habitual lateness moves an invoice out of a forecast window, as in "Customer X historically pays 18 days late; that shifts their USD 8,400 invoice out of the 30-day window into day 48." A payroll crunch warns of a shortfall at payday. A thin data warning appears when too few payments are on record, so the confidence band (the range around the estimate) is set to the default ±30%. A no-connector warning says the forecast runs on CSV data only, with no real-time accounts payable or recurring cost data, so the bands are wider than normal.